The platform engineer for a recipe app has a ticket that reads only "give the agent server more room." The server is self-hosted Claude Managed Agents on Kubernetes, and its agents now split ingredient checks across large batches of helpers. She needs to know which fields to edit.

Those helpers come from dynamic workflows (beta), in which an agent-written script starts many agents in the background. With `scheduler.max_concurrent_turns` at its default, a server runs up to 128 of them at once plus 128 other turns. Because the app's runs often near 128, each server should have 4 vCPUs and 8 GiB of memory, and an extra 1 GiB if the Files API is used.

On Kubernetes both values go in the server values file, under `server.resources`. The CPU amount belongs in `requests.cpu`, and the memory amount belongs in `limits.memory`.